Whenever Ingrid needs to run a scripted check with `mcp-inspector --cli`, she first shuts down her browser session, afraid that two programs saving tokens at once will corrupt the file. The precaution is unnecessary. Concurrent MCP Inspector processes that use the file secret store are safe: a CLI run next to a web session serializes on a lock beside the secrets file, and each write is verified by reading it back.

She can drop her `chmod` reminder as well. The MCP Inspector writes the secrets file with mode `0600` and re-tightens the permissions at startup. It cannot always do so, for instance when the file has another owner or sits on a read-only mount. In that case the log and the settings footer in the web client say so.